The platform team at an online retailer routes all outgoing model traffic through an in-house proxy, known as a model gateway. It accepts exactly the same requests as the Claude API and checks a single credential that stays valid for a long time. The developer of a returns-handling agent wants the company's self-hosted Claude Managed Agents server to call through it, and assumes that `inference.provider` has to become `gateway`.

For this kind of gateway, the server should keep the default provider, `anthropic`. Environment variables do the work:

1. Set `ANTHROPIC_BASE_URL` to the gateway's address.
2. Set either `ANTHROPIC_API_KEY` or `ANTHROPIC_AUTH_TOKEN` to the credential that the gateway expects.

The `gateway` provider is for other cases: short-lived tokens, a credential in another header, the gateway's own model IDs, Amazon Bedrock's InvokeModel format, or Google Cloud's `rawPredict` format.